**For the follow-up run of the scheduled reviewer, should I just write a second schema from scratch?**

The Claude Cookbook recipe "Build a scheduled repository reviewer" merges instead, so the shared half lives in one place and the two schemas can't drift apart. It takes `FIRST_REVIEW_SCHEMA` (`review_id`, `verdict`, `findings`) and adds `previous_review_id`, `previous_finding_ids` and `resolved`, the list of previous finding ids that no longer apply. In Python, for the Claude Agent SDK's `output_format`:

```python
CONTINUITY_PROPERTIES = {
    "previous_review_id": {"type": "string"},
    "previous_finding_ids": {"type": "array", "items": {"type": "string"}},
    "resolved": {"type": "array", "items": {"type": "string"}},
}
FOLLOW_UP_REVIEW_SCHEMA = FIRST_REVIEW_SCHEMA | {
    "properties": FIRST_REVIEW_SCHEMA["properties"] | CONTINUITY_PROPERTIES,
    "required": [*FIRST_REVIEW_SCHEMA["required"], *CONTINUITY_PROPERTIES.keys()],
}
```